**Some requests to my Claude API support agent are trivial and some are hard. I don't want to classify them myself to decide when reasoning is needed. Is there a setting for that?**

Yes, adaptive thinking. It is the option for cases where you want Claude, rather than your own code, to control both when it thinks and how much. Turn it on with the `thinking` parameter:

```
thinking: {type: "adaptive"}
```

Claude then determines the thinking depth for each request, so your application needs no difficulty classifier in front of it and no token budget to tune. Confirm that the Claude model you call supports adaptive thinking before you enable it.